**Q: My Linux bot joins customers' Zoom meetings that belong to other accounts. Is anything changing for it in 2026?**

Yes. The Meeting SDK Linux reference in the partner-built Zoom plugin for Claude, part of the anthropics/knowledge-work-plugins repository, flags this as important in its 2026 authentication update: "Beginning **March 2, 2026**, apps joining meetings outside their account must be authorized." Your bot fits that condition, because the meetings it joins belong to accounts other than its own. The rule as written covers that cross-account case. The same reference names three ways to authorize such an app: the App Privilege Token (OBF), the ZAK Token (Zoom Access Key), and the On Behalf Token.